"Read declines honestly" is the fourth check in the fictional card-declines triage reference in anthropics/oncall-kit. The responder goes to `logs` and samples 20 decline reasons. The point of the sample is to sort the declines by origin, because the reference holds that issuer declines, gateway errors and the shop's own risk rejections "are three different incidents" rather than a single problem.